**Connect storage** is the Claude Console dialog used when setting up customer-owned storage on Amazon S3, the Enterprise Frontier Safeguards (EFS, beta) feature that keeps Sealed Safety Data in a customer's own bucket. The dialog does two jobs: it provides the setup file, and it tests the setup. Getting the setup file and connecting the bucket are tasks for an Organization Admin in the Claude Console.